**One conduct rule across all MCP spaces**

Whether a participant comments on a pull request, posts in a Discord channel such as `#general`, or speaks at a working group meeting, the same behavioral rules cover them in the Model Context Protocol (MCP) project. No repository, channel or meeting falls outside those rules. The document that sets them is the project's Code of Conduct.